Path B of the `rfq-to-quote` skill in Claude for Manufacturing adapts a prior part's CAD model for a quote line, but the customer's drawing remains the geometry. Every dimension and tolerance on the geometry estimate is read from the drawing and cites its view and zone, and no tolerance is carried over from the prior part. Path B fits a line only when every difference between the prior part and the drawing is a driving parameter of the prior model. A feature present on only one of them, or a dimension that no driving parameter controls, rules it out.